Bringing long context to other Claude products was something Anthropic described as under exploration in August 2025. At that point the 1 million token context window was offered in public beta through the Claude Developer Platform, Amazon Bedrock and, per an August 26 update, Google Cloud's Vertex AI. The statement appeared in Anthropic's announcement "Claude Sonnet 4 now supports 1M tokens of context," dated August 12, 2025.